**Adspirer Retail Media Ads is read-only, right? It reports on my campaigns but can't change them?**

No, it can change them. Adspirer Retail Media Ads, a plugin on the Claude marketplace, has full campaign read and write access, and it plans, launches and optimizes campaigns on both Amazon Ads and Walmart Connect. The control on that write access is approval: according to the plugin's listing, it needs the user's approval on every spend-affecting change. The plugin can therefore do the editing itself, and per the listing any change that affects ad spend waits for you to agree to it.